**Q: My Claude Desktop third-party setup works great on my laptop. Can I just copy the app's saved config files to a colleague's machine?**

Don't do that. The configuration files that Claude Desktop saves for itself shouldn't be copied to another device, or to another user account. The supported way to move a configuration is **Export**: open the configuration window with **Developer → Configure Third-Party Inference…**, select the configuration you want in the top-right picker, click **Export**, and choose a format. Export acts on the selected configuration and leaves the local settings on your laptop untouched, so your working setup stays as it is.